**Protecting recent work before Claude for M365 storage is switched back**

A skill saved to claude.ai stays there, and a downloaded transcript keeps a record of a conversation. A Claude for M365 user on Windows needs both safeguards before an administrator returns the add-in to the store it used after a Microsoft 365 update. That reversal pulls out the restored chats and skills, plus anything added or edited since they were restored, with no guarantee that the work can be returned later. The procedure that causes this is called undoing the swap, and saving comes first.